Claude Tag, the Claude app that works in Slack channels, can search every public channel in a connected workspace by keyword. That reach includes public channels Claude hasn't been added to. No admin setting turns the search off. An Owner of the Claude organization can narrow it, however, by limiting the search to the channels Claude is in.